**Q: Our internal MCP server rejects anonymous requests. I assumed a managed server in Claude Desktop on 3P could only authenticate with OAuth. Is that right?**

No, OAuth is one of three choices. A managed MCP server, meaning a connector that an administrator deploys to users' devices, can authenticate by any of these methods:

- OAuth sign-in, as in an entry with `"oauth": true`
- A headers helper, an executable named in `headersHelper` that prints the request headers as a flat JSON object
- A TLS client certificate

You set up authentication only if the server requires it. For a token sent in a request header, use the helper rather than the entry's `headers`, which are meant for values that aren't secret.